**No `instance` key in a reported SDK server config**

Code that reads an in-process MCP server's config from `get_mcp_status()` in the Python Agent SDK will not find the server object there. The input type `McpSdkServerConfig` has `type`, `name` and `instance`, but the status output drops `instance` and keeps `type` (`"sdk"`) and `name`. That reduced, serializable version is called `McpSdkServerConfigStatus`.

```python
# response is the result of ClaudeSDKClient.get_mcp_status()
for server in response["mcpServers"]:
    config = server.get("config", {})
    if config.get("type") == "sdk":
        print(config["name"])  # there is no config["instance"]
```